A production and a sandbox connector can both exist for the same research platform. In that case Claude is to pass along the tools of one connection, the one the advisor names or otherwise the first found, and say in chat which. Alongside those exact tool names go the platform's name, any filters the advisor requested (content type, collection, author or period) and the topics as plain subjects free of client names, holdings, balances and ages. Together these form the research subagent dispatch in `/pre-meeting`, from Anthropic's Claude for Financial Advisors plugin.